**Q: Clicked Not now on the moved-folder prompt by mistake. Permanent?**

No. In Claude Desktop on macOS 14 or later, **Not now** declines the offer to keep a renamed or moved folder connected, and that session won't use the folder until you connect it again. To restore access yourself, connect the folder to the session from its new location.

You may also get another chance at the prompt, because Claude Desktop can ask again after you restart the app. If it does, check the new and old locations that it shows, then click **Keep connected** if the change was yours.